Henrik, who looks after an HR database, wants to show the model some sample questions with their answers, but every sample that he has drafted is the same kind of simple lookup. He would like a set to model his own on.

The Claude Cookbook guide "Text to SQL with Claude" (September 23, 2024), built in Python on the Claude API with `claude-sonnet-5-5`, uses three few-shot examples, meaning question-and-SQL pairs placed in the prompt. They run on SQLite `employees` and `departments` tables.

"List all employees in the HR department." uses a `JOIN` with a `WHERE` filter:

```sql
SELECT e.name FROM employees e JOIN departments d ON e.department_id = d.id WHERE d.name = 'HR';
```

"What is the average salary of employees in the Engineering department?" uses `AVG(e.salary)` over a `JOIN`:

```sql
SELECT AVG(e.salary) FROM employees e JOIN departments d ON e.department_id = d.id WHERE d.name = 'Engineering';
```

"Who is the oldest employee?" sorts and limits:

```sql
SELECT name, age FROM employees ORDER BY age DESC LIMIT 1;
```

Henrik rewrites all three with his own table names.